**The model changed although nobody chose one**

Mateo builds internal dashboards for a grocery chain and uses Claude Code through Microsoft Foundry. He has never picked a model. After an update, `/status` reports Sonnet 5.6, while last month it said Sonnet 5.5.

A session with no model set runs on the default for the account, which the `default` alias also selects with the `--model` flag or the `/model` command. In Claude Code v2.1.354, `default` changed to resolve to Sonnet 5.6 wherever it had been Sonnet 5.5, and Microsoft Foundry was one such place.

The same release moved accounts whose default is Opus, under two conditions: an Opus default changed to Opus 5.6 if the account can use Opus 5.6, and only on providers where the `opus` alias resolves to it. If Mateo wants a specific model, he can run `/model` and select one.